**Curious about timing. In a real run of Claude's batch API, how long did a small batch take, and what expiry did it get?**

One recorded run comes from the Claude Cookbook's Python example for the Message Batches API, dated October 8, 2024. It sent four short questions in one batch. The batch was created at 00:46:30 UTC and ended at 00:46:47, roughly 17 seconds later, and all four requests succeeded. Its `expires_at` fell exactly 24 hours after `created_at`:

```
Created: 2024-10-08 00:46:30.694748+00:00
Ended: 2024-10-08 00:46:47.283392+00:00
Expires: 2024-10-09 00:46:30.694748+00:00
```

Those numbers describe that single four-request batch.